The Hard rule describes itself this way: "This is a checkpoint, not a difficulty judgment." It ends two Anthropic system prompts for the Claude API's beta advisor tool, the coding block for Claude Haiku 4.5 and the checkpoint block for Opus executors. Under it, the executor model must call the stronger advisor model, in the same turn or an earlier one, before the task's first `write_file`, `edit_file`, or state-changing bash call. One-line edits are included. Read-only orientation commands (`ls`, `cat`, `grep`, `find`) do not count as state-changing and may come earlier.